**Q: I'm pretty new to this. My code that adds people to Zoom came back with "400 Bad Request" and I don't know where to start looking. What does it mean?**

It points at the data you sent. The Zoom plugin's "User and Meeting Creation Chain" guide, in the anthropics/knowledge-work-plugins GitHub repository, lists invalid user data as the cause of a 400 Bad Request during Zoom user provisioning. Its fix has two checks: confirm that the email is in a valid format, and confirm that the required fields are present. The same guide recommends validating input early, checking the email format before making any API call.